Step one of setup is identical everywhere for a team that wants to list, read, and answer Anthropic's Safety Cases from code: check whether the Compliance API is on, and turn it on if it is off. That holds for the Claude API, for Claude Platform on AWS, and for Claude Models on Google Cloud (Anthropic managed). The reason is that this capability, the Safety Cases API, is a component of the Compliance API, with beta status on every one of those platforms.